**Test plan: integration checks for code that writes agent memories**

System under test: a Python service that manages a Claude Managed Agents memory store, a persistent set of text files called memories (public beta; the SDK sets `agent-memory-2026-07-22`). Each case starts from a scratch `store` and this fixture:

```python
memories = client.beta.memory_stores.memories
a = memories.create(store.id, path="/team/a.md", content="alpha")
b = memories.create(store.id, path="/team/b.md", content="beta")
```

**Case 1: duplicate create.** Call `memories.create` again at `/team/a.md`. Expect `409` with `memory_path_conflict_error` and a `conflicting_memory_id`, since create never overwrites. The service should switch to `memories.update`, which takes the memory's ID.

**Case 2: rewrite and move in one call.** Expect success, because `update` accepts `content`, `path`, or both.

```python
memories.update(a.id, memory_store_id=store.id, path="/team/c.md", content="gamma")
```

**Case 3: rename collision.** Passing only a `path` renames the memory. The destination here is occupied, so expect `409 memory_path_conflict_error`.

```python
memories.update(a.id, memory_store_id=store.id, path="/team/b.md")
```

**Case 4: stale hash.** The first call plays a concurrent writer, and the second submits the hash from before that write.

```python
memories.update(b.id, memory_store_id=store.id, content="beta 2")
memories.update(
    b.id,
    memory_store_id=store.id,
    content="beta 3",
    precondition={"type": "content_sha256", "content_sha256": b.content_sha256},
)
```

Expect `409` with `memory_precondition_failed_error` on the second call. The service passes if it re-reads the memory and retries against the fresh state.

**Case 5: mixed listing.** Iterate over `memories.list(store.id, path_prefix="/")`, whose results are `Memory | MemoryPrefix`. The service should inspect `type` on every entry. It may read `content_size_bytes` and `content_sha256` from `"memory"` entries, but only `path` from `"memory_prefix"` entries, the directory-like nodes of a hierarchical listing.